**When Authorization server is required**

**Authorization server**, the field that names the OAuth issuer for a Claude Desktop managed MCP server, is mandatory in two groups of cases:

* With a client secret, a secret helper script, or **Auto-connect with your identity provider**, it must be set.
* With **Omit resource parameter** or **Auto-connect**, it must hold a single entry, unless **Tenant ID** is set or both **Authorization URL** and **Token URL** are set.

Outside these cases the field is optional. An administrator can still fill it in to pin sign-in to a known issuer.